**Q: I'm fairly sure error 8 in the Zoom Video SDK for Windows is a "slow down" signal. Can you confirm, and tell me what 9, 10 and 100 are while you're at it?**

Confirmed. `ZoomVideoSDKErrors` code 8 is `Call_Too_Frequently`, meaning the API was called too often, and the Windows troubleshooting guide in the Zoom plugin for Claude fixes it by adding `Sleep(200)` between calls. Code 9 is `No_Impl`, a feature that is not implemented, with no solution listed. Code 10 is `Dont_Support_Feature`, a feature that is not supported, and the advice is to check the SDK version. Code 100 is `Unknown`, an unknown error, for which you check the logs.